An `mcp_oauth` credential, the OAuth type that a Claude Managed Agents vault holds for an MCP server, is rotated by updating it with new secret values. In the Python SDK the call takes the credential's ID as its first argument, the owning vault as `vault_id`, and an `auth` object of type `mcp_oauth`. That object carries the new `access_token`, its `expires_at` time, and the new `refresh_token` nested under `refresh`. Vaults are in beta.

```python
client.beta.vaults.credentials.update(
    credential.id,
    vault_id=vault.id,
    auth={
        "type": "mcp_oauth",
        "access_token": "xoxp-new-...",
        "expires_at": "2099-12-31T23:59:59Z",
        "refresh": {"refresh_token": "xoxe-1-new-..."},
    },
)
```